**Reading a Python middleware line by line**

This complete program fragment registers a middleware, a function that the Anthropic Python SDK runs around each HTTP request to Claude:

```python
from typing import Any

from anthropic import Anthropic, APIRequest, APIResponse, CallNext


def trace(request: APIRequest, call_next: CallNext) -> APIResponse[Any]:
    print("sending", request.method, request.url)
    response = call_next(request)
    print("received", response.status_code)
    return response


client = Anthropic(middleware=[trace])
```

*The imports.* `APIRequest`, `APIResponse` and `CallNext` come from the top-level `anthropic` package, just as `Anthropic` does. `Any` belongs to the standard `typing` module and fills in the return annotation.

*The signature.* A synchronous middleware takes the outgoing request and `call_next`, the next handler, and returns `APIResponse[Any]`.

*The first `print`.* Nothing has been forwarded yet, so this line runs on the way out. The attributes `request.method` and `request.url` can be read here. This is also the place where a middleware could substitute a different request.

*The `call_next(request)` line.* It hands the request onward and yields the response. It is the dividing point of the function.

*The second `print`.* This line runs on the way back and reads `status_code` from the object that `call_next(request)` returned.

*The `return`.* The function gives back either that same response, as `trace` does, or a replacement for it.

*The constructor.* The `middleware` parameter of `Anthropic` takes a list, which explains the brackets around the single function. Two functions named `first` and `second` would be registered as `Anthropic(middleware=[first, second])`.